A language school's app has a chat where learners ask about current festivals in Spain and read the reply word for word. Staff now also want a monthly newsletter that blends such replies with lessons written by teachers, and the developer asks whether the source links can go.

The app uses the web search tool in the Claude Messages API, and the answer depends on how the output is shown. The chat displays API outputs directly to end users, so citations to the original source must be included. The data is in each `text` block's `citations` array, where every `web_search_result_location` has a `url` and a `title`.

The newsletter is the other case. When an application modifies outputs before display, including by reprocessing them or combining them with its own material, it should display citations as appropriate based on consultation with its legal team.